A founder of a drug discovery startup, Lorenzo, has been burned before by datasets that turned out to be free for universities only. Before his team builds on target-disease data pulled through Claude, he wants to know whether a for-profit company may use it.

With Claude's Open Targets connector, it may. The Open Targets Platform data available through the connector is available for both academic and commercial use. The Platform is marked with CC0 1.0, which dedicates the data to the public domain and allows downstream users to consume it without restriction. Lorenzo should keep one distinction straight: CC0 1.0 applies to the data, while the connector code itself carries a different license, Apache 2.0. More information on the data terms is in the Open Targets Platform licensing documentation.